**A Zoom personal room with no fixed time**

For a personal room that recurs without a fixed time, the Zoom plugin's meeting lifecycle example leaves `start_time` and `duration` out of the request entirely. Its sample, titled "My Personal Room", relies on the meeting type value `3` (recurring with no fixed time) and on two settings: `use_pmi: true` and `join_before_host: true`. The example, which lives in the plugin's rest-api skill in Anthropic's knowledge-work-plugins repository on GitHub, calls this pattern a PMI meeting.

```javascript
const pmiMeeting = {
  topic: 'My Personal Room',
  type: 3,
  settings: {
    use_pmi: true,
    join_before_host: true
  }
};
```